A single application-wide user profile is one of the points where Enterprise Frontier Safeguards (EFS) setup differs on Claude Platform on AWS and Claude Models on Google Cloud (Anthropic managed). In this arrangement, a company uses one user profile for its whole application. On these two platforms, the company must ask its Anthropic account team about the arrangement first, and it should have created no user profiles at all when it asks.